# Decision guide: choosing an attestation value on the claude.ai Security posture page

The Security posture page in claude.ai Organization settings rates controls, each a security setting or practice that Anthropic recommends. A person can record how the organization stands on a control by making an attestation. An attestation is a human statement and is separate from the outcome of any check. Most controls accept one. That includes automatic controls, which are normally rated by an automatic check of the setting, and it holds whether the check passes or fails.

## Which value fits?

| Situation | Value | Identifier |
| --- | --- | --- |
| The control is in place | Completed | `completed` |
| The control is missing, and the organization accepts the risk | Accepted risk | `accepted_risk` |
| The control is missing | Failed | `control_failed` |

Accepted risk and Failed both say that the control is not in place. What separates them is whether the organization accepts the risk.

## What does the choice do to the result?

That difference changes the rating. While an accepted risk is in effect on an automatic control or a manual control (one that a person decides), the control counts as Passed even though it has not been implemented. Attesting `control_failed` yields a Failed result.

## Should it have an end date?

By default, saving an attestation gives it an end date 90 days after the save. The person saving can opt to save it with no end date, and then it has none.

## Where is the choice made?

Attesting takes place on the Security posture page, by someone who can attest. The Compliance API is limited to reading attestations and cannot create them.